**First time doing this, so bear with me. What's the overall shape of a sandbox chart reinstall for self-hosted Claude Managed Agents on GKE, and may I tidy up our egress settings while the file is open?**

Leave the egress settings alone. Reinstalling doesn't remove old policies, so the only edits to the sandbox values file (`cma-values.yaml`) are these: remove `gke.sandboxAPIVersion` if you set it, and make any `image.tag` or `image.references` match your server's release. Change no other `egress` or `gke` value.

That edit is the first of four steps, in this order:

1. Edit the sandbox values file.
2. Reinstall the chart.
3. Update the owner references to `agents.x-k8s.io/v1beta1`, which is step 6 of the `v1beta1` move.
4. Delete leftover volumes, only those whose sandbox is gone, because deletion is permanent.